A developer calling `messages/create` in the Claude Messages API can ask for four thinking behaviors: Claude judging for itself whether to think and how much, no thinking at all, no thinking up front but progress updates that carry text, or thinking against a token budget (now deprecated). In that order, they are selected with `"adaptive"`, `"disabled"`, `"between_tools"` and `"enabled"`, placed in the `type` key of the request's `thinking` field. No Claude model accepts all four.